It is late on a Friday, and Grace, a tenant administrator at a veterans services office, plans to enter her identity provider's OIDC details, close her laptop, and check on Monday whether logins work. She should add one step before leaving.

On the **Single sign-on** step of the Claude for Government setup wizard, connecting OIDC means filling in the provider's details and selecting **Connect**. That connection takes effect immediately for every person, and Grace is one of them. For that reason she should select **Test sign-in** while she is still signed in, and only sign out afterward. Administrators also keep an emailed sign-in link as a fallback, which works for addresses at a verified domain.